No request leaves Anthropic when a Claude Enterprise Inference hooks endpoint URL is unparseable or isn't an `https://` URL on port 443. That case is recorded as `DlpWebhookBlockedError`. A connection to the AI security server can also break before the full answer arrives, through failed name resolution, a refusal or reset, an unsuccessful TLS handshake, or network trouble on Anthropic's side. That case is recorded as `DlpWebhookTransportError`. Both are filed under `webhook_error`, and the circuit breaker, which suspends enforcement after sustained failures, disregards them.